Kwame builds internal tooling for a recruiting agency. His best instructions for Claude are not a single block of text but a short back-and-forth, and he worries that a template stored on his server can only hold one string.

Prompts in a Python Model Context Protocol (MCP) server have no such limit. An MCP prompt is a pre-written template that clients can use, and its function returns a list of messages, typed `list[base.Message]`, that can be sent directly to Claude. Because the result is a list, he can build complex prompts with multiple user and assistant messages when needed. The simplest case holds a single entry:

```python
from mcp.server.fastmcp.prompts import base

def format_document(
    doc_id: str = Field(description="Id of the document to format")
) -> list[base.Message]:
    prompt = f"Reformat the document {doc_id} with markdown syntax."
    return [base.UserMessage(prompt)]
```

For his back-and-forth, Kwame returns several messages in that list.